**Env var vs. JVM system property: which wins?**

*I changed a tracing environment variable for the Anthropic Java SDK and nothing happened. The client does use `fromEnv()`. I believed the environment always had the last word.*

It doesn't. Three Java system properties outrank the environment variables in the Anthropic Java SDK's OpenTelemetry configuration:

- `anthropic.openTelemetry`
- `anthropic.openTelemetryTracesContentMode`
- `anthropic.openTelemetryTracesMaxContentBytes`

When one of these is set, its value takes precedence over what the environment says. Since you already build the client with `fromEnv()`, which is the condition for reading the environment variables at all, check next whether your application's launch configuration sets any of the three properties. Remove the property, or change its value instead of the variable.